# Briefing: Claude Platform Compliance API

**What happened.** Anthropic published "Audit Claude Platform activity with the Compliance API" on March 30, 2026, announcing that the Compliance API was available on the Claude Platform.

**What it provides.** Admins gain programmatic access to audit logs, and that access spans their Claude Platform organization. An audit log here is a record of security-relevant events in the organization.

**Who it serves.** Anthropic names security and compliance teams as the users. With the API, those teams can follow user activity and watch for configuration changes. They can also bring Claude usage data into their existing compliance infrastructure.

**What it tracked at announcement.** Anthropic listed two categories as the ones the API tracked at that time. The first was admin and system activities, which modify access to or configuration of resources; creating an API key is one example. The second was resource activities, which are user-driven actions that create or modify resource data; downloading a file is one example. The list describes the API as of March 30, 2026.

**A limit to note.** The phrase "Claude usage data" does not extend to inference activities. The Compliance API does not log user interactions with the model or model activities.

**Further reading.** Anthropic directs readers to the Anthropic Trust Center, which hosts the documentation for the Compliance API.